**Q: What's `caller` on a computer tool call? Claude beta Messages API.**

It identifies which party invoked the tool call. There are two possibilities: the model made the call directly, or a server tool made it on the model's behalf. The field's type is `BetaToolUseCaller`.

You will find `caller` on the tool use blocks of the computer toolset, the group of keyboard, mouse and screen actions, for example `BetaComputerRightClickToolUseBlock`, `BetaComputerScreenshotToolUseBlock` and `BetaComputerScrollToolUseBlock`. It sits beside `type`, `id`, `input`, `name` and `toolset_name`. Because `caller` is optional, a block may come without it, and code that reads these blocks should handle its absence.